The Data and privacy page in claude.ai, found under **Organization settings** at claude.ai/admin-settings/data-privacy-controls, holds the **Encryption keys** area for Claude Enterprise. To add a Google Cloud KMS key as the customer-managed encryption key (CMEK), click **Add key**, type a **Display name**, select **Google Cloud KMS**, and tick the checkbox confirming that you have read the CMEK documentation. Adding the key is permanent, and it turns off or changes some features for every user. For a first trial of CMEK, use a separate organization.